**Q: I'm new to MCP apps. Once my widget is showing in the chat, how does its JavaScript talk to anything outside the iframe? Is it rendered once and then frozen?**

It stays live. An MCP app is an MCP server that also serves interactive widgets, which the host (the chat application) renders in an iframe. According to the `build-mcp-app` skill, part of the `mcp-server-dev` plugin in anthropics/claude-plugins-official, the script inside that iframe communicates with the host through the `App` class from `@modelcontextprotocol/ext-apps`.

The link is a persistent bidirectional connection. For as long as the conversation is active, the widget remains alive. It keeps receiving new tool results from the host, and it can send the user's actions back the other way.